`pathlib.Path.resolve()` followed by `.is_relative_to(root)` is the Python way to validate the `path` input of the Claude API's text editor tool (`text_editor_20250728`). The first call produces the canonical form of the model-supplied path, and the second confirms that it lies inside a fixed project root. Since `path` is untrusted model output, requests that escape the root are rejected, whether through `..`, symlinks, outside absolute paths or URL-encoded traversal like `%2e%2e%2f`. Other languages use their own built-in path utilities. The raw value never goes directly to `open()`, `writeFile` or `unlink`.